An architecture firm exposes its drawing archive to Claude through an MCP tunnel in Claude Enterprise, deployed with Docker Compose. The developer later added a second host and is now unsure on which machine to look up the certificate that the setup depends on.

For Docker Compose, the fingerprint of the certificate authority (CA) is printed in the deployment directory, and on the first host when hosts were added:

```bash
sudo cat data/ca.crt | openssl x509 -noout -fingerprint -sha256 | cut -d= -f2 | tr -d : | tr A-F a-f
```

The output is a SHA-256 value of 64 hexadecimal characters that shows which CA under **Certificates** on the tunnel's page belongs to the install. An install with its own server certificate has a different command. On a release before 3.0.0, the firm asks its Anthropic account team for the fingerprint instead.